**Q: Developer API key vs. Console Admin API key in the Claude Console: what's the difference, and isn't a developer key always locked to a single workspace?**

They serve different jobs, and a developer key is not necessarily limited to one workspace. In a Claude Console organization, a Developer API key is for calling Claude, and it does so in one workspace or in several. Workspaces are the divisions inside the organization, such as one per team.

A Console Admin API key is for managing the organization as a whole, and only admins can create one.

An application that sends requests to Claude therefore wants a Developer API key. A script that administers the organization wants a Console Admin API key, and someone with the developer role needs an admin to create it.